The owner of an online tea shop looks at her card statement and feels sure that part of her ad spending buys nothing. With one free afternoon, she wants to start on the costliest leak and skip the trivial ones.

That is the purpose of `ad-waste-finder`, a skill in the Google Ads and Meta Ads Skills plugin by PaidSync.ai in the Claude marketplace. Its listing says it finds where ad money is wasted and ranks the findings in dollars, so she can see which item costs the most. The inputs depend on the platform: search terms exports from Google Ads or Microsoft Advertising, and ads exports from Meta or LinkedIn. The listing gives "where am I wasting money" as a question to use it for, so she can provide her files and ask in those words.